Amir was hired to run events at a neighborhood nonprofit and has now inherited the volunteer program, which he has never managed. His director hands him a set of documents made with Claude and worries that he won't know where to begin.

The volunteer management documents Claude creates are detailed enough for staff who are new to the work to implement. The onboarding guide goes through processes step by step, the templates carry customization instructions, and the Excel tracking system uses clear labels and notes. For orientation across the whole set, Claude Academy suggests one addition: a simple overview document titled "How to Use This System" that tells staff which materials to use when. With that overview on top, Amir can see whether a given moment calls for the onboarding guide, a message template or the tracking workbook.